`whiteboard:write:file` and `whiteboard:read:file` are the two granular OAuth scopes in the Zoom Whiteboard File group of granular-scopes.md, the endpoint-to-scope reference bundled with the partner-built Zoom plugin in Anthropic's knowledge-work-plugins repository. According to that reference, "Upload file for whiteboard import" uses `whiteboard:write:file` or `whiteboard:write:file:admin`, while "Download Imported Whiteboard File" uses `whiteboard:read:file` or `whiteboard:read:file:admin`.